An admin can let an RBAC custom role manage an organization plugin marketplace and can later take that permission away. Both changes leave a record in the Claude Compliance API activity feed (`GET /v1/compliance/activities`), with the role given in `role_id` and the marketplace given in `marketplace_id`. Granting the permission appears as `marketplace_manager_role_assigned`, while withdrawing it appears as `marketplace_manager_role_unassigned`.